**Q: I added a sibling git worktree with `/add-dir`, so my Claude Code skill with `paths` patterns should activate for the files there. Why doesn't it?**

Adding the worktree is only part of the job. After `/add-dir`, you also need to ask Claude to `cd` into that worktree. Once Claude has changed into a directory that you added outside your primary working directory, check the skill's `paths` patterns against Claude's current directory.

Two other routes get the skill activating for files in a sibling worktree:

- Start Claude Code inside that worktree.
- Move the running session there with `/cd`.